A whistleblower or ethics hotline, a fraud risk assessment with anti-fraud programs, and management's monitoring of whether controls are effective all need a place when controls are classified for SOX 404 compliance. The finance plugin in Anthropic's `knowledge-work-plugins` repository puts the three in a single group. Its `audit-support` skill counts them as entity-level controls, the term it uses for broad, organization-level controls whose effect reaches multiple processes.